A status panel for a warehouse company's internal assistant crashes when it renders session details. The developer, Tobias, calls `.join()` on every array in the startup message that the TypeScript Agent SDK emits, and some of those arrays are sometimes missing.

That message is `SDKSystemMessage` (`type: "system"`, `subtype: "init"`), and its type shows which fields he can rely on. The required fields are `type`, `subtype`, `uuid`, `session_id`, `apiKeySource`, `claude_code_version`, `cwd`, `tools`, `mcp_servers`, `model`, `permissionMode`, `slash_commands`, `output_style`, `skills` and `plugins`. The `plugins` field is an array of `{ name, path }` objects.

The optional fields are `agents`, `betas`, `terminal_slash_commands`, `plugin_errors`, `fast_mode_state`, `fast_mode_disabled_reason`, `effort` and `capabilities`. Tobias guards those and reads the required ones directly:

```typescript
if (message.type === "system" && message.subtype === "init") {
  console.log(message.tools.join(", "));          // required
  console.log((message.agents ?? []).join(", ")); // optional
}
```